**`sandbox.network.allowedDomains` and HTTP hooks**

`sandbox.network.allowedDomains` is the Claude Code setting where each HTTP hook's host should be listed in two setups, both with the Bash sandbox on. The first is Claude Code running behind a company proxy. The second is a self-hosted runner that uses the `--proxy-authorization-*` options. Version 2.1.339 (December 7, 2026) changed how HTTP hooks are sent in those setups, and the listing instruction came with that change.